A founder planning her own app-generation product wants to know what criteria a similar company used when it picked an AI model and a place to run it. Spring.new, whose platform lets business teams build custom applications from natural language prompts, offers a documented case. Anthropic's customer story says Spring.new evaluated multiple AI models and then selected Claude on Google Cloud's Vertex AI for three reasons. The first was reliable code generation and tool execution. The second was enterprise security and compliance, since running on Vertex AI provided the enterprise-grade security that Spring.new's customers required. The third was performance and scalability, because infrastructure performance also influenced the decision. The founder can use those three headings as a starting list for her own comparison.